**Graceful stop versus kill, as far as memory goes**

*Quick comparison please. What does each do to mounted memory stores on a self-hosted Managed Agents worker?*

For memory stores in self-hosted Claude Managed Agents sandboxes (beta), the outcomes are:

- **Graceful stop during a session, or stopping the session's work item:** the worker uploads new and changed memory files and removes the store directories. It sends no deletions, so a memory the agent deleted stays in the store unless an earlier sync already removed it.
- **Kill:** no teardown runs. Edits that were not yet synced are lost, and the store directories stay on the filesystem.

Leftover directories matter, because a worker fails a work item if anything already exists at a store's mount path.